**Cutting back and forth when building web UIs with Claude Code**

Much of the back and forth in a Claude Code session goes away once Claude is equipped with tools that help it reach its goals. Web UI work shows how. A developer who wants Claude Code to test the interface directly needs to give it control of a browser tab. That ability comes from installing the Claude in Chrome extension.